**An exception class that hides two different failures**

A language-learning startup's Python wrapper around the Compliance API maps each status and `error.type` pair to one exception. For sessions on users' machines (local sessions), unavailable endpoints and a single missing session both surface as the same exception.

Both responses are 404s of type `not_found_error`, so only the message text separates them. `Local session not found.` concerns one session ID. `Local sessions are not available.` means the local session endpoints are unavailable to the parent organization. With `status` as the HTTP code and `body` as the parsed JSON:

```python
error = body["error"]
if status == 404 and error["type"] == "not_found_error":
    if error["message"] == "Local sessions are not available.":
        action = "keep IDs, retry next run"
    elif error["message"] == "Local session not found.":
        action = "check the list endpoint"
```

This is an exception to the usual rule of matching on status and type. Messages might be reworded over time, so unknown text needs a fallback.